**Q: A model writes our eval tasks and some come out broken. Should I hand-fix those and add a filter afterwards?**

The eval-audit-and-sweep audit checklist, from Anthropic's "Picking the Right Model" workshop, advises against relying on that. Its rule for generated tasks is "fix the generator, not the filter." When tasks come from a pipeline, whether templated, synthetically generated or model-written, problems found in the output are usually symptoms of something upstream. Patching individual bad items or adding a post-hoc filter tends to leave siblings of the same bug in place. The checklist has Claude suggest adjusting the generator and then regenerating the tasks.